Cowork's OpenTelemetry logging and Claude Code monitoring deliver activity by push, streaming it to an OTLP (OpenTelemetry protocol) collector. An admin configures the OTLP endpoint and the content-capture settings, and the organization runs the collector and storage itself under retention policies of its own choosing. The Compliance API's local and remote session endpoints, open only to Claude Enterprise organizations, work by pull instead: a client queries and exports over HTTPS from infrastructure that Anthropic hosts, authenticating with the Compliance Access Key the organization already holds.